**EDR install events in Claude Desktop on 3P**

EDR install events are one kind of data in the OpenTelemetry export of Claude Desktop on third-party (3P). They contain what Claude's virtual machine reports about the install of an EDR sensor. Because they belong to the export, they are telemetry for the organization's own OpenTelemetry collector, a connection that is off until it is set up and separate from Anthropic-bound telemetry.